# Worked example: following one Required Consent through initialization

Suppose an in-house attorney runs `--init` on integration-management, the post-closing M&A skill in the corporate-legal plugin of Anthropic's claude-for-legal repository. She uploads the full purchase agreement (PA) but no contract list. The company name and date below are hypothetical.

The PA's Required Consents schedule names a landlord. The skill directs Claude to capture the counterparty, contract type and contractual deadline:

```yaml
- id: "CON-001"
  counterparty: "Example Landlord LLC"
  contract_type: "lease"
  required_consent: true
  pa_deadline: "2026-06-30"
  status: "not_started"
```

Post-closing obligations in the PA are handled differently. Each is mapped to a workplan item in the phase matching its deadline, with `pa-obligation` in `deadline_basis`.

Her input determines how full the tracker is. The full PA yields a complete workplan, Required Consents with deadlines, and PA dates. Adding a contract list would have produced the contract assignment tier list too. A deal summary or to-do list would have left Required Consents as placeholders in a standard skeleton, and with no documents she would have filled in consents and contracts on a standard scaffold herself.

The landlord's consent then falls under the critical Day 90 item requiring all Required Consents to be obtained or escalated by the deadline. Day 90's other critical item is resolving Tier 3 change of control contracts. Its high-priority items are a secondary consent push, benefits plan assumption or termination documentation, and the recommendation to keep separate, merge or dissolve the entity.

The closing summary counts this consent among Required Consents, separately from Desired Consents, which come from diligence and carry no PA deadline. It also gives the workplan item count, close date, consents deadline and rep survival expiry. Because contracts are not yet imported, she runs `--contracts` next, then `--report`.